Claude Science, Anthropic's agentic research app, ships with configurable capabilities for common scientific workflows. These are backed by optional connections to more than sixty scientific databases and roughly 150 curated skills. When a project spans domains, the app plans and routes across them automatically. Public databases and other third-party resources are governed by their own licenses and use terms, and organizations are responsible for ensuring that their use, including commercial use, complies with those terms and with their own entitlements.